A postdoc in a cell biology lab looks back over her month and sees that most of it went to stitching scripts together, pulling records out of public databases, and redrawing the same plot for her advisor. Very little time went to deciding which experiment to run next.

Anthropic's product guide for Claude Science describes this kind of work as the product's purpose. According to the guide, Claude Science was built to handle a scientist's most analysis-heavy work and repetitive workstreams. It names three chores that Claude Science takes on: pipeline assembly, database wrangling and figure iteration. These match the postdoc's scripts, records and plots. The guide's stated reason for this division of labor is that the scientist's time then goes to design decisions and to interpreting results.